**The 10 percent premium and the models it covers**

The 10 percent premium on Claude Models on Google Cloud (Google managed) applies to Claude 4.5 and later models when they are called through a multi-region or regional endpoint. The baseline for the comparison is the global endpoint. In the regional case, where requests go only to one named region such as `"us-east5"`, the premium reflects infrastructure costs for dedicated regional capacity.